**Q: Aren't "Slack binding created" and "Slack access scope created" two names for the same thing? Both put a Claude Code agent in a channel.**

They record different things in the Claude Compliance API (`GET /v1/compliance/activities`). `ccr_agent_slack_binding_created` means a Claude Code agent was assigned to a Slack channel or workspace as its dedicated agent. It carries `agent_id` (for example `"cagt_01HX..."`), `slack_channel_id` (for example `"C01ABC..."`, empty when the agent was assigned to the entire workspace) and `slack_team_id` (for example `"T01ABC..."`).

An access scope, recorded as `ccr_agent_slack_access_scope_created`, grants the agent access to an additional channel beyond the one it is assigned to. Use the binding activity to learn where an agent became the dedicated agent, and the access scope activity to learn where it received extra access.